**`POST /v2/users/me/meetings`**

`POST https://api.zoom.us/v2/users/me/meetings` is the Zoom REST API call that creates a meeting. It takes the headers `Authorization: Bearer {accessToken}` and `Content-Type: application/json`. The quick start in the Meeting Automation guide of the partner-built Zoom plugin for Claude sends a JSON body with four fields: `topic`, `type` set to 2, `start_time` as a UTC timestamp, and `duration`.

```bash
curl -X POST "https://api.zoom.us/v2/users/me/meetings" \
  -H "Authorization: Bearer {accessToken}" \
  -H "Content-Type: application/json" \
  -d '{
    "topic": "Automated Meeting",
    "type": 2,
    "start_time": "2024-01-15T10:00:00Z",
    "duration": 60
  }'
```